**Q: Beyond reading papers, what can Claude Science do while I'm still planning experiments and haven't ordered anything yet?**

Several planning tasks fall under "Discover and plan," the early research stage in Anthropic's Claude Science product guide. On the design side, Claude Science covers experiment and protocol design, construct design, and assembly strategy for ordering. For surveying the field, it covers competitive trial scans that are cross-referenced with the availability of preclinical models. It also covers hypothesis generation against pathway and ontology references. These sit in the same stage as literature review and as target and indication assessment, and the guide presents all of them as ways Claude Science compresses the early cycle of reading, reconciling and designing.